The two-seed reproducibility check of a Clinical Trial Forecast simulation is written down in the same file as the agent's implementation choices and its ordered record of what was run and what each run output. This requirement is part of the simulation brief, the prompt `prompts/sim_brief.md` that the skill in anthropics/life-sciences gives to the agent building the trial's Monte Carlo model. The file that collects all three, one of five required deliverables, is `run_log.txt`.